**Q: I keep wondering which interfaces the Zoom Meeting SDK offers on Android, and whether things have shifted between versions. Does the Zoom plugin for Claude have somewhere to look that up?**

Yes. In Anthropic's `knowledge-work-plugins` repository, the Zoom plugin's Android Meeting SDK reference (`skills/meeting-sdk/references/android.md`) points to `../android/references/android-reference-map.md` for two jobs: interface discovery and version drift checks. Interface discovery means finding which SDK interfaces exist, and a version drift check means looking for differences that arise across versions. The path is written relative to the folder that holds `android.md`. The map is a separate file from `../android/SKILL.md`, which the same reference names as the general starting point for Android Meeting SDK questions.